Olu manages IT for an accounting practice and has found three different Model Context Protocol (MCP) servers that all claim to connect to the same spreadsheet tool. He opens the official MCP Registry hoping for an endorsed winner, or a list sorted from best to worst by the people who run it. The MCP Registry Working Group does not take on that task: ranking or choosing between MCP server implementations on behalf of MCP clients or end users is out of its scope. The registry is an open catalog that helps people discover, evaluate, and install publicly available servers, and it supplies metadata such as identity, packages, runtime configuration, and capabilities. Comparing the three candidates and picking one remains Olu's decision.